A Python developer is building a dashboard for a podcast show-notes generator. Every job row needs three controls: check what the agent is doing, close the job but keep its history, and discard it.

Each job is a session in Claude Managed Agents (beta), and the Python SDK has one call per control:

```python
retrieved = client.beta.sessions.retrieve(session.id)
print(f"Status: {retrieved.status}")

# Close the job and keep its history
client.beta.sessions.archive(session.id)
```

To discard a job:

```python
client.beta.sessions.delete(session.id)
```

All three methods take the session's ID. The `.status` of a retrieved session is `idle`, `running`, `rescheduling` or `terminated`. Archiving blocks new events and preserves history. Deleting is permanent and removes the record, events and associated sandbox. Since a `running` session can be neither archived nor deleted, the retrieved status tells the dashboard when to disable those two buttons.